# Troubleshooting: a plugin version failed the Anthropic directory's checks

**Symptom.** You submitted a plugin to Anthropic's directory through the developer portal at claude.ai/directory/manage, and a scanned version doesn't pass.

**First check.** Find out whether the submission was rejected, because the repair differs. Open the plugin's **Review** tab. A rejected submission states that the version was not approved, and it is the only kind of submission that shows a **Resubmit for review** button there. Two things cause a rejection: a reviewer's decision, or a failed security scan on a plugin that has never been published.

**Case 1: the submission was rejected.** The directory has stopped scanning it, so pushing code is not enough.

1. Read whatever the reviewer asked for under **Requested changes** on the **Review** tab.
2. Update the plugin and push the fix.
3. Select **Resubmit for review**. Every check runs again.

If you disagree with the rejection, appeal before step 2. Editing or resubmitting the plugin removes that option.

**Case 2: the submission wasn't rejected.** Push the fix to the tracked branch, which is the branch the directory watches for new versions. Then select **Check for new commits** on the plugin's page. If you skip that button, the directory finds the commit at its next scheduled check.

**What users see meanwhile.** For a plugin that is already live, the listing goes on serving the last published version until a newer one is published. That holds whether the new version failed or is held for a reviewer.

**If the fix passes but stays unpublished.** Check whether the earlier failure came from the security scan. When the security scan fails a new version, the versions that follow also wait until an Anthropic reviewer clears the plugin.